**How to load, validate and hand off a payer's claims corpus**

These steps finish payer onboarding in the fraud-detection skill of Anthropic's anthropics/healthcare repository. They correspond to step 5 (Load + validate) and step 6 (Hand off) of LOAD-CLAIMS.md, and Claude follows them once the converter, the script that maps raw claims into the canonical tables, has been written.

1. Run the converter.
2. Run the payer's validation script at `~/.claude/data/healthcare/fraud-detection/ingest/<payer>/validate.sql`. It covers four kinds of checks:
   - Row counts are compared with the payer's original data.
   - A null rate is measured for each required column: `claim_id`, `billing_npi`, `hcpcs`, `dos_from` and `allowed_amount`.
   - Formats are tested for two columns, as shown below.
   - A referential check confirms that every `claim_lines.claim_id` exists in `claims`.
3. Report the counts along with any validation failures.
4. Print the absolute path to `~/.claude/data/healthcare/fraud-detection/data-cache/corpus.duckdb`.

The two format checks are:

```sql
billing_npi ~ '^\d{10}$'
hcpcs ~ '^[A-Z0-9]{5}$'
```

The first pattern accepts a billing National Provider Identifier (NPI) only when it is exactly ten digits. The second accepts an HCPCS code only when it is exactly five characters, each an uppercase letter or a digit.

After the path is printed, the main skill resumes with `corpusDb=<that path>`.